**Reference Card: Which Script Answers Which Preserved-Thinking Question**

Preserved thinking is the Claude API check, present on models such as Claude Sonnet 5.5 and later and Claude Mythos 5.1, that ties each `thinking` block's `signature` to the `system` prompt, the `tools` set and the messages that preceded it. The `/claude-api preserved-thinking-migration` workflow of the Claude API skill includes two Python 3 scripts for investigating it. Neither has dependencies.

| Question | Tool | What comes back |
|---|---|---|
| Is the check even running? | `drop_block_probe.py --self-test` | A three-request proof; the exit code is non-zero when the check is inactive |
| Where might my code rewrite history? | `prefix_diff.py --scan` | Grep matches across the repository for the usual culprits |
| What differed between one request and the next? | `prefix_diff.py` on consecutive request bodies | The difference, limited to the parts the check compares and named in the API's vocabulary |
| What reasoning was lost, and why? | `drop_block_probe.py` replaying a capture | What the API dropped and the reason, per turn and per conversation |

The two modes of `prefix_diff.py` complement each other. The scan reads source code, while the diff reads request bodies that were captured. The probe supplies the API's side by replaying a captured conversation with the controls switched on.

Credentials matter only for the probe's live modes. `prefix_diff.py` needs none, and neither script prints them.

Both files live under `shared/preserved-thinking-migration/` inside the skill's base directory. Prefix that directory to the path and run from your own project directory so relative capture paths resolve there:

```bash
python3 "$SKILL_DIR/shared/preserved-thinking-migration/drop_block_probe.py" --self-test
```

`SKILL_DIR` stands for the skill's base directory.